**Argo CD, Helm 4 and other readiness questions**

A team that deploys through Argo CD and runs Helm 4.0 isn't ready yet. Automated sync has to be switched off until the source it syncs from reflects the edits, and Helm 4 is acceptable only from 4.1.1 (Helm 3 also works). The team further needs cluster administrator rights, a server on the latest self-hosted Claude Managed Agents release, and the archive for that release with images already pushed. Together these are the requirements for moving sandboxes on GKE from the Agent Sandbox `v1alpha1` API to `v1beta1`.